**`workflow_run.status_running` and `workflow_run.status_idle` (Claude Managed Agents, beta)**

`workflow_run.status_running` is emitted when a Claude Managed Agents workflow run, background work started by the session's agent, begins to execute, and again each time it resumes after being idle. `workflow_run.status_idle` is emitted every time the run goes idle, whatever the cause. Two orderings are worth handling: a run that starts idle emits `workflow_run.status_idle` first, and a run that ends while idle goes from that event to `workflow_run.status_ended` with no `workflow_run.status_running` between them.